A corporate development manager is writing a short internal note on the add-ons her team might use with Claude for acquisition research, and for each one she wants to record exactly which tools it exposes. For Third Bridge, the plugin in the Claude marketplace that brings insights from industry experts into financial and business analysis, the entry is brief. Its listing shows a single item under Tools:

```
third_bridge_content_query
```

No other tool is listed for the plugin. The name fits what the plugin is described as doing, which is querying Third Bridge's Library of expert content and data. In her note she writes one line for Third Bridge, giving `third_bridge_content_query` as its only listed tool.